**Q: Got a 403 with api_key_requester_unconfirmed while changing a key. I'm nervous about retrying in case it makes things worse. What should I do?**

Retrying is fine: it is safe to send the same request again. In the Claude API, the error code `api_key_requester_unconfirmed`, found in `error.details.error_code` with HTTP status 403, means the API could not confirm that the request came from your organization, so it refused a change to an API key.

If the error keeps coming back after you resend, contact Anthropic support and give them the `request_id` from the error response. Logging that value whenever the error appears means you'll have it ready.